Halfway through its first run, a Terraform apply for an e-learning platform's new S3 bucket stops with an error. Some resources exist and others don't, and the engineer is tempted to tear everything down by hand.

A rerun is simpler. The configuration sets up customer-owned storage for Enterprise Frontier Safeguards (EFS, in beta), where Anthropic keeps a Claude workspace's Sealed Safety Data in a bucket in your AWS account. After a first apply that fails partway, running the identical apply again creates whatever is still missing.

A related problem appears if her own AWS account already holds the bucket from an earlier apply. The bucket name doesn't need to change. She keeps it and either restores the Terraform folder's state or runs `terraform import`.

These fixes don't cover a name held by a different AWS account, which requires a new storage destination with another bucket name.